**Oops. I started deleting the wrong claude.ai project, but luckily the Compliance API call errored out with a 429. Does the error mean it rolled back?**

It does not mean that. On a project in the new projects experience, Delete project can end in a partial delete. A 429 can arrive after some of the project's sessions were deleted, and so can a 503 that carries no error code. Those sessions stay deleted even though the call failed. The project itself may still exist: call Get project details with a Compliance Access Key that has the `read:compliance_user_data` scope and covers the project's organization, and if it returns the project, the project is not deleted yet. Export anything you want to keep before the first delete call. These endpoints serve Claude Enterprise organizations only.